**Writing a runbook: exact commands so we never overlook an EFS case or notice?**
*We're a platform with separate buckets for US and EU.*

Use Pub/Sub notifications on every bucket. For Enterprise Frontier Safeguards (EFS, beta) on Claude models on Google Cloud, enable Pub/Sub in the project that holds the buckets, then create an `OBJECT_FINALIZE` notification for each of two object prefixes, `review-cases/` and `review-notices/`. Together they keep you from missing a Safety Case to review or a Safety Notice. Both publish to the `efs-cases` topic:

```bash
gcloud services enable pubsub.googleapis.com --project=BUCKET_PROJECT_ID

for bucket in YOUR_BUCKET_US YOUR_BUCKET_EU; do
  for prefix in review-cases/ review-notices/; do
    gcloud storage buckets notifications create gs://$bucket \
      --topic=efs-cases --event-types=OBJECT_FINALIZE \
      --object-prefix=$prefix --project=BUCKET_PROJECT_ID
  done
done
```

Add a final runbook step to create a subscription, which is what delivers alerts to your ticketing or on-call tool.